**Is there a way to ask Claude something on my Mac without switching over to the Claude app every time?**

Yes, that's what quick entry is for. It's a feature of Claude Desktop on Mac that gives you instant access to Claude from whatever app you're in. Without leaving your current task, you can start a chat, capture a screenshot, share an application window, or dictate a message by voice. Once you enable the shortcut, a double-tap of the Option key brings up a text box. Claude Desktop has to be running for this to work, but it can sit in the background with its window hidden. Quick entry is macOS only: it needs macOS 12 or later, and voice dictation needs macOS 14 or later.